The session's organization in Claude Managed Agents (beta) is the organization that runs the session. Its keys survive the main migration of Claude API calls out of a `limited` cloud sandbox, so removing them is handled as a separate job. That job has two parts: take the remaining Claude API calls that use those keys out of the sandbox, and then remove the keys themselves.